**Q: We want to roll out AI across the whole company. Where does Anthropic's guide say to begin?**

Anthropic's Enterprise AI Transformation Guide begins with organizational groundwork. Step 1, titled "Lay the foundation," says that enterprise-wide AI transformation starts by establishing the groundwork that makes sustainable adoption and measurable impact possible. Three pieces of that work are named directly: defining your AI strategy, driving alignment, and establishing a clear AI governance framework. The step also covers further best practices. Anthropic says these practices were gleaned from its own experience working with leaders to chart the course for their organizations' AI journeys.